**Our legal team signed a Business Associate Agreement directly with Anthropic a while back. I figured that would smooth the way for Enterprise Frontier Safeguards on Google Cloud. Does it?**

It has the opposite effect for now. When a company holds a Business Associate Agreement (BAA) with Anthropic, Enterprise Frontier Safeguards (EFS) is not currently available for that organization on Google Cloud's Agent Platform. The restriction is stated for the organization, so it turns on your company having the agreement. Keep it distinct from the rule about content: EFS, which is in beta, also may not carry traffic that includes protected health information (PHI), even under a BAA with a cloud provider.